**I added "Claude Science: Research and analysis" and assumed that included everything. Why don't I see Protein structure?**

That set holds the plugin named **Claude Science**, but Protein structure isn't in it. The Claude Science plugins inside Claude are split across two sets, and every plugin other than **Claude Science** belongs to **Claude Science: Life sciences**.

The Life sciences set contains these twelve: Biomedical literature, Gene and protein lookup, Protein structure, Protein design, Small molecules, Human genetics, Cancer genomics, Gene regulation, Single cell, Pathways, Omics datasets, and Drug research. For Protein structure or any other plugin on that list, **Claude Science: Life sciences** is the set you need.